**`ccr_agent_proxy_rule_created` as a lookup for credentials**

`ccr_agent_proxy_rule_created` can identify the Claude Tag Bundle credential behind an Activity Feed rule event that doesn't name one. Find the created event with the same `rule_id`, if the feed recorded one, and read its `injected_credential_id`. Then look for a later `ccr_agent_proxy_credential_rotated` event with that ID in `previous_credential_id`. If there is one, its `credential_id` is the credential's new `id`. The Claude Tag API is in beta and available to Claude Enterprise organizations only.